**Getting the status code without parsing the error string**

*I've been running a regex over `err.Error()` to pull out the HTTP status when a Claude API call fails in Go. It feels fragile. Does the Anthropic Go SDK expose something structured?*

It does. A response with a non-success status comes back as an error of type `*anthropic.Error`, and that value holds the `StatusCode` directly. It also keeps the `*http.Request` and `*http.Response` of the call, plus the JSON of the error body, which is exposed much like other response objects in the SDK. Extract it with `errors.As` and drop the regex:

```go
var apierr *anthropic.Error
if errors.As(err, &apierr) {
	fmt.Println("status:", apierr.StatusCode)
}
```

Errors that don't originate from the API, such as a failed connection, have other types and won't match this check.